The `DiffDialog` keybinding context controls Claude Code's earlier diff viewer, which `/diff` opens outside fullscreen rendering once the `cc-plugin-diff` mod is disabled. `diff:dismiss` (Escape) closes the viewer, or returns to the file list from the detail view. `diff:previousSource` (Left) and `diff:nextSource` (Right) switch diff sources. `diff:previousFile` (Up, K) and `diff:nextFile` (Down, J) move between files in the file list, and in the detail view they scroll up or down one line.